**Q: I'm moving my Go service to version 2 of Anthropic's Go SDK and went looking through the anthropic-sdk-go repository on GitHub for the upgrade steps. All I found was a short pointer. Am I missing something?**

You aren't missing anything. The Anthropic Go SDK, anthropic-sdk-go, does have a version 2, but the instructions for upgrading to it aren't written out in the repository. The migration note kept there only tells you to follow the migration guide, and that guide is published in the Claude API docs. Open the Claude API documentation, find the migration guide for version 2 of the Go SDK, and work through your upgrade from there.